**Q: Our Claude apps gateway hostname points to a public IP, but the firewall blocks all inbound internet traffic. Why does Claude Code still refuse to sign in?**

The firewall doesn't change the outcome. At sign-in, Claude Code rejects a Claude apps gateway whose hostname resolves to a public IP address, and that holds even when the internet can't reach the address.

The check exists because of what a gateway can do. It can push settings to users' machines, and those settings can include hooks that run shell commands. Refusing public addresses helps keep users from signing in by accident to a malicious gateway on the public internet. Keep your own gateway off the internet as well, usually by giving it a private address reachable on your internal network or over a VPN.